**In my document chat, the continue requests never mention the file a user attached back on turn two. How long does that file need to stick around?**

Keep it available while the conversation is in use. A message thread (Claude Messages API beta, `thread` field, header `message-threads-2026-08-12`) holds files by reference, so the stored conversation points to the file rather than containing it.

Continue requests carry only the messages since the previous response, which makes older attachments easy to overlook, but turn two is still part of the conversation that the server continues. The rule covers every file the conversation uses, whichever turn introduced it, so tie file cleanup to the end of the conversation instead of the end of one request.